**What should a government red team gather before applying for Red Team Access in Anthropic's Cyber Verification Program?**

A government red team applying for this Cyber Verification Program (CVP) tier, which covers authorized offensive testing with Claude, needs three things:

1. The name of the testing team, its lead, and its approximate headcount.
2. Confirmation that each test is authorized in advance by someone with authority over the systems.
3. One of the following: team members with offensive security certifications such as OSCP, GPEN, or CREST Registered Tester; public evidence of the team's work, such as research or conference talks; or a redacted internal test report.

The Red Team Access security control attestation applies as well, and matching this category doesn't guarantee approval.